**True or false? Where tool results go in a Claude API agent**

**1. In standard tool use, a tool's result lands in Claude's context before the next tool is called.**
True. Claude calls, receives the result in context, reasons about it, and then makes the next call. Reading a profile, looking up orders and checking inventory in order is three round trips. Each one adds tokens and latency, even though most of that intermediate data will not be used again.

**2. In programmatic tool calling, every result also passes through Claude's context.**
False. Programmatic tool calling has Claude write a script that runs in the code execution container. When the script invokes a tool, the container pauses while the call is executed, and the result is handed to the running code instead.

**3. A script in programmatic tool calling can trigger only server-side execution.**
False. The call may be executed client-side, by your harness (the code that handles tool calls), or server-side, on Anthropic infrastructure.

**4. Your application has to perform the request when Claude uses web search or web fetch.**
False. Both tools are server-side. Claude supplies a query or a URL, and Anthropic executes it and returns results with citations. Use them for information past Claude's training cutoff, such as news, current events or recent docs, or for the content of a particular URL.

**5. The memory tool stores its data with Anthropic.**
False. Memory is a client-side tool for saving context across sessions. Claude reads and writes a `/memories` directory, and you implement the backend that stores it.